**Linking a Zoom chat button to its click handler**

Connecting a button to the code that reacts to it depends on one string. In the sample Team Chat bot from the Zoom plugin (anthropics/knowledge-work-plugins), the string set when the button is defined comes back on a click as `actionItem.value`, so the Cancel button reaches the `cancel` case.

```javascript
{ text: 'Cancel', value: 'cancel', style: 'Danger' }
```

```javascript
case 'cancel':
  await sendTextMessage(toJid, accountId, '❌ Cancelled');
  break;
```

Besides `Danger`, the demo's other two buttons use `Primary` and `Default`. The linking string is the `value` field, one of three (`text`, `value`, `style`) on each object passed to `sendMessageWithButtons`.